A Windows administrator at a logistics firm has finished editing the Claude Desktop policy under `HKLM\SOFTWARE\Policies\Claude` for the company's move from its cloud provider to Claude Enterprise. He assumes that this one policy also governs the developers' coding work. It doesn't cover everything: Claude Code keeps its own managed settings, apart from Claude Desktop's configuration, and reviewing them is a separate step of the migration.

On Windows, he should look in each of these places:

- The `Settings` value under `HKLM\SOFTWARE\Policies\ClaudeCode`
- `managed-settings.json` in `C:\Program Files\ClaudeCode\`
- The `managed-settings.d` folder in `C:\Program Files\ClaudeCode\`

The keys that matter for the move are `forceLoginMethod` and `forceLoginGatewayUrl`, which can keep Code sessions on a Claude apps gateway, and `allowedProviders`, which must include `"anthropic"` if it is set.